**Q: I'm new to this. What's the basic idea that Claude Code was designed around, and why does it work through a terminal?**

According to Anthropic's September 29, 2025 article on the Claude Agent SDK, the key design principle behind Claude Code is that Claude needs the same tools programmers use every day. That means being able to find the appropriate files in a codebase, write and edit files, lint the code, run it and debug it, sometimes repeating these actions iteratively until the code succeeds. The terminal is how Claude gets those tools. Anthropic reports finding that once Claude had access to the user's computer via the terminal, it had what it needed to write code the way programmers do.